A developer at a small advisory firm is adapting Anthropic's Claude for Financial Advisors plugin, a set of workflows for Claude Cowork. Her firm's custodian stores accounts and the names attached to them, and she can't find any record for a family as a whole. She wants to know which of the plugin's instructions handle a system like that.

The file she needs is `partials/rules/account-only-systems.md`, headed "Systems that know accounts, not households". Its rules cover a system whose records are accounts and the people or entities that own them, and it names a custodian as one such system. The defining trait is that the system has no household object to look up. Claude therefore can't ask such a system for "the Okafor household" directly, and the file sets out how a household's accounts get identified instead.